A freelance developer named Tomás is writing typed classes for a client's integration and keeps seeing the same tiny yes-or-no structure nested inside larger ones. He wants to know what to call it and what holds a model's feature information as a whole.

In the beta Models API of the Claude platform, `BetaModelCapabilities` is the object that holds a model's capability information. The small repeated structure is `BetaCapabilitySupport`, an object with exactly one field: a boolean named `supported`, which indicates whether the model supports the capability in question. An illustrative value looks like this:

```json
{ "supported": true }
```

Because `BetaCapabilitySupport` has that single field, Tomás can define one class for it and reuse it wherever the API reports on a capability, reading `supported` each time.